**Q: I keep mixing up what belongs to the agent and what belongs to the session in Claude Managed Agents. For a minimal Java setup, how do the settings split?**

Tool behavior is set when you create the agent. The permission policy, such as `auto` (Java SDK 2.63.0+), and the `enabled` values for `web_fetch` and `web_search` are configured on the agent's toolset, `BetaManagedAgentsAgentToolset20260401Params`, which is passed to `.addTool(...)` of `AgentCreateParams`.

The run's details are set when you create the session. `SessionCreateParams` receives the environment through `.environmentId(...)`, the async tools setting through `.asyncTools(...)` and a label through `.title(...)`, next to `.agent(...)`, which references the existing agent. A session can override the agent's model, system prompt and tools for itself only, using the `agent_with_overrides` form of `agent`.